**`extraKnownMarketplaces` for assigning release channels**

`extraKnownMarketplaces` is the settings key an admin uses to register a Claude Code plugin marketplace for users. It also assigns release channels, the setup in which two differently named marketplaces point at different refs of the same plugin. Rather than letting each person choose a channel, the admin gives each user group the `extraKnownMarketplaces` entry that matches its channel, for example `stable-tools` for one group and `latest-tools` for another.